Jonas is scripting a build-agent image that pins one Claude Code release. He has already imported Anthropic's release signing key into `gpg`, and now needs the official checksum list for that release plus proof that nobody altered it.

Each Claude Code release has a manifest, `manifest.json`, listing SHA256 checksums for every platform binary. Releases from `2.1.89` onward also have a detached signature, `manifest.json.sig`. He sets `VERSION` to the release he wants, downloads both files and verifies one against the other:

```bash
REPO=https://downloads.claude.ai/claude-code-releases
VERSION=2.1.89
curl -fsSLO "$REPO/$VERSION/manifest.json"
curl -fsSLO "$REPO/$VERSION/manifest.json.sig"
gpg --with-fingerprint --verify manifest.json.sig manifest.json
```

These commands need a POSIX shell with `gpg` and `curl`; on Windows that means Git Bash or WSL. Jonas uses the manifest only if the output shows no `BAD signature` and the `Primary key fingerprint` line matches `31DD DE24 DDFA B679 F42D 7BD2 BAA9 29FF 1A7E CACE`.